Suppose a long conversation is half finished on Claude Opus 5.6 on the day a team migrates, and its next turns need the reasoning built up so far. It should stay where it is until it ends. Moving it would silently cost it that reasoning: the API drops the Claude Opus 5.6 thinking blocks without raising an error, because Claude Fable 5.2 can't read them. Only this direction is affected, as a conversation handed from Claude Fable 5.2 to Claude Opus 5.6 retains its reasoning.